Nadia built several skills, subagents and MCP integrations for her data science group. She'd like to retire the unused ones, but surveying colleagues gives vague answers.

Claude Code's OpenTelemetry `claude_code.tool_result` event has a `tool_parameters` attribute, a JSON string whose contents depend on the tool. Claude Code emits it when `OTEL_LOG_TOOL_DETAILS=1` is set. MCP tool calls include `mcp_server_name` and `mcp_tool_name`, the Skill tool includes `skill_name`, and the Agent tool, or the legacy Task tool, includes `subagent_type`. By parsing that JSON and counting values, Nadia sees which of her additions people actually run.

One exception applies to the flag: for Claude Desktop's in-process servers, in sessions that Claude Desktop owns, the `mcp_server_name` and `mcp_tool_name` pair appears even when the variable is off.